**Q: I'm scoping some integration work and want a rough sense of size. How big is Zoom's Video Management API? I'd guess a couple dozen operations split into a handful of groups.**

That guess is accurate. The Video Management reference in the partner-built Zoom plugin for Claude, kept in Anthropic's knowledge-work-plugins repository, counts 25 endpoint operations for the Zoom Video Management API. They sit on 11 path templates, because several paths accept more than one HTTP method, and they are grouped under 5 tags.

The tags divide the operations this way: Channels has 6, files has 1, Permissions has 4, Playlists has 7 and Videos has 7. Playlists and Videos are the largest groups, and the files tag holds only the upload operation.